Suppose a person attests on the claude.ai Security posture page that an automatic control is Completed (`completed`), yet the automatic check of its current value against the recommended value is failing. A tool that requests current results will not see that control as `passed`. The result given for it is `failed` in the response of the Compliance API's Security posture endpoint.